**Q: Final numbers for the tinyexpr C-to-Rust port?**

A: Run 2 of the Claude Code Migration Kit, on 2026-06-11, produced a full Rust port of tinyexpr, a C expression parser of about 730 lines. According to the kit's RUN-NOTES.md, 11/11 translated integration tests passed. The original C smoke suite was also re-run and scored 4,930/4,930, with zero inherited failures. The port was left with 23 TODO(port) markers and 1 BUG(port) marker, and the notes report all of them as accounted for. BUG(port) is the kit's marker for upstream defective behavior that is reproduced bug-for-bug and fixed only after parity.